Triage requests is a Claude Tag use case built around a Slack intake channel, a channel where people post what they need. Claude answers the requests it can, flags the ones that duplicate others, and routes the rest. Unlike monitoring or bug fixing, which need a connection to an external service, triage works on Slack content alone. Claude Tag is available on Team and Enterprise plans and isn't offered on individual plans.